To see which transactions make up a total in a QuickBooks Online or Xero report, a Claude user can drill from that figure directly into the underlying entries. The reports available for this are the standard financials: profit and loss (P&L), balance sheet, cash flow, trial balance, general ledger, aging for accounts receivable (AR) and accounts payable (AP), and transaction lists. The Claude marketplace listing that describes this reporting belongs to NumbersGame MCP.